Lead authority in a Model Context Protocol (MCP) group covers the group's operations and does not extend to specification approval. A working group Lead may, however, sponsor Specification Enhancement Proposals (SEPs) that fall within the group's scope. A Lead of the Transports working group, for example, can sponsor an in-scope SEP, but being Lead gives no power to approve the specification change.